# How to Sequence a Zoom Probe SDK Diagnostic Run

The Zoom Probe SDK tests a user's device, browser and network before that user joins a meeting or session. The `probe-sdk` skill in the partner-built Zoom plugin for Claude, found in Anthropic's knowledge-work-plugins repository, describes a common lifecycle pattern of six steps.

1. **Initialize.** Set up `Prober` / `Reporter`.
2. **Get media access.** Request media permissions and enumerate the devices.
3. **Run targeted diagnostics.** Use `diagnoseAudio` for audio and `diagnoseVideo` for video.
4. **Run the comprehensive network diagnostic.** Start it with `startToDiagnose` and stream its stats to the UI.
5. **Report and gate.** Produce the final report and apply readiness gates.
6. **Stop and clean up.** The calls for this step are `stopToDiagnose`, `stopToDiagnoseVideo`, `releaseMediaStream` and `cleanup`.

In this order, permissions and device enumeration come before the audio and video checks, and those targeted checks come before the broader network run. The readiness gates are applied at step five, together with the final report, and cleanup is a step of its own at the end.

For documentation beyond this outline, the skill cites two official locations for the Probe SDK: https://developers.zoom.us/docs/probe-sdk/ and https://marketplacefront.zoom.us/sdk/probe/index.html. It also names a reference sample, the GitHub repository `zoom/probesdk-web`, at https://github.com/zoom/probesdk-web.